Browsing part of a Claude Managed Agents (beta) memory store, the persistent storage that agents keep across sessions, relies on two filters: `path_prefix` and `depth`. Not every entry in the response is a `Memory` document, because the return type is `Memory | MemoryPrefix`. Both filters belong to the ListMemories operation, which is a `GET` request to `/v1/memory_stores/{memory_store_id}/memories`.